# Annotated work log: linking an AWS account

Omar kept this log while he linked an AWS account in Anthropic's Verification Portal for Claude Platform. The notes explain each step.

**09:02. Portal says “Admin access needed”. I'm signed in to our sandbox organization.**
*Note:* The organization is the first thing to check. Omar meant to link from production, so he opened the portal there. Had he already been in the right organization with a role that can link accounts, **Try again** would have been the step. Lacking the role, he would have asked someone who holds it.

**09:15. Ran the setup and verified immediately. “Couldn’t verify access”.**
*Note:* A cloud can need a minute to apply the setup, so an instant failure proves little.

**09:17. Waited, clicked Try again. Same message.**
*Note:* The likely causes that the portal lists beneath the message come next. Omar used **Back to instructions** to compare his work with the setup.

**09:40. Grace says her portal shows the account as not linked and asks whether I started.**
*Note:* Her view is expected. Before verification succeeds, the attempt exists only in Omar's browser, and every other admin sees an unlinked account.

**10:05. None of the listed causes fits. Wrote to the AWS admins.**
*Note:* His question was whether a resource control policy stops principals outside the AWS organization from assuming roles. The matching check on Microsoft Azure concerns a Reader role given to Anthropic's app in some other way, such as in the Azure portal. That assignment gets deleted, and a subscription owner runs the second of the Verification Portal's two commands again.